**The Claude Enterprise seat migration: what it is and what it touches**

Claude Enterprise has offered two seat types, Standard and Premium. Anthropic is retiring both and replacing them with a single Claude Enterprise seat, under which usage is billed at API sticker price. Anthropic performs the migration manually, and an admin does not need to do anything to trigger it. On the migration date, all Standard and Premium seats in the organization are converted to Claude Enterprise seats.

The conversion happens in place. Admins do not reissue seats, invites do not need to be re-sent, and nobody has to be removed from a seat and added back.

Among labels and names, three items change on the migration date:

- Seat type labels switch from Standard or Premium to Claude Enterprise.
- Billing line items use the new Claude Enterprise seat name.
- In organizations that provision users through SCIM, the group mapping labels may need updating.

The organization itself is the same one as before. No new org is created, and the organization ID and UUID keep their values. The following also stay as they were:

- all user accounts and sessions
- SSO configuration and domain verification
- Compliance API access and existing keys
- admin roles and permissions
- feature and capability toggles

An admin who worries that the move means setting up SSO again or issuing new Compliance API keys can drop both tasks from the plan. The finance team, on the other hand, should expect the new seat name to appear in billing line items where Standard and Premium used to be.